**Managed settings (Claude Code)**

Managed settings are Claude Code settings that IT or DevOps enforces across an organization. User settings and project settings cannot override them. They arrive in one of two ways: from Anthropic's servers through the admin console, or by deployment to devices at an OS-level path outside `~/.claude`. Server-managed delivery applies only on eligible configurations. Use managed settings for security policies, compliance requirements, or standardized tooling across a fleet.